Lena, a technical writer, has Claude confined to reading her project, but she wants it to consult a shared style guide folder elsewhere on disk. Adding that folder as a working directory is more than she wants.

Claude Code v2.1.315 or later offers `permissions.blockReadsExemptPaths` for this. The setting `permissions.blockReadsOutsideWorkingDirectories` makes Claude's file tools refuse reads outside the working directories, and the exemption list lifts that refusal for the folders or files Lena names without turning them into working directories. When the file tools read a listed path, her ordinary permission rules and permission mode decide what happens.

The exemption affects file tools only: what a sandboxed shell command can read stays exactly as it was. The key is Host only, so she passes it with the `--settings` flag instead of saving it in a settings file.